A developer on a slow connection is adjusting how a newly added public file gets parsed. Downloading it again after every tweak is costing him the afternoon.

The fraud-detection skill in Anthropic's `anthropics/healthcare` repository has a flag for this. Its reference fetch script can run only the ingest step:

```
node scripts/fetch-reference.js <q> <name> --ingest-only
```

Here `<q>` is the quarter and `<name>` is the name of the source's `SOURCES` entry. With `--ingest-only`, the script tests the source's read_csv options against files that are already cached, without re-downloading them, so he can change an option and rerun it.

One step remains once the file loads properly. REFERENCE-DATA.md says to record the per-source quirk in `scripts/CLAUDE.md` and to add the detector mapping, meaning which detector uses the source, to REFERENCE-DATA.md itself.